When grouping the rows of a `/context` breakdown in a TypeScript Agent SDK application, switch on each row's `kind` and keep `name` for display. The `name` string is the label that `/context` prints, for example `Messages`, and is not meant for classification. Expect that some rows may report zero in `tokens`. Each such row, found in the `categories` array of `SDKContextUsage`, has the type `SDKContextUsageCategory`.

```typescript
// usage is an SDKContextUsage
const usedRows = usage.categories.filter((row) => row.kind === "used");
for (const row of usedRows) console.log(row.name, row.tokens);
```